**Whether an unlisted change counts as breaking**

Any change that leaves an existing user worse off counts as a break, even when no listed example matches it. The examples that do exist fall into five groups, covering configurations that stop being valid, configurations that plan differently, state that fails to read or reads as something else, plans that apply differently, and rising requirements. The grouping, and the warning that it is illustrative and open-ended, belong to REVIEW.md, which guides pull request review for the Anthropic Terraform provider.